A copywriter hears that a large company redid its branding with AI and asks two things: why it bothered, and what happened to the marketing staff. Anthropic's case study on etoro's "Know better" rebrand addresses both. On the first, etoro's view is that selling an AI-first product only works if the company uses AI on its own work too, so its teams used Claude for research and strategy and Claude Design for implementation. On the second, CEO Yoni Assia said, "AI didn't replace anyone. It gave etoro's marketing team better tools." The study also reports a change in process. The rebrand had to be compliant in every territory, and compliance became part of how the work gets made instead of a final legal pass.